For an account of how Cursor gave every coding agent an isolated virtual machine (VM) of its own, there is a talk from Code with Claude San Francisco. Its title is "Giving coding agents their own computers: how Cursor built cloud agents," and the speaker was the Head of Engineering for Cursor's async agents, Alexi Robbins.